A 61% saving within 2 points came from one Anthropic search on tau2-bench retail, which moved from Claude Opus 5 to Claude Sonnet 5 at `low` effort. It stayed in the preset pass-rate band by a fraction of a task and missed the search's own stricter floor. Prompt edits yielded nothing durable, and a second search, from the lower-cost model at default effort, retained no change. Separately, added cache breakpoints lowered cost per task with a pass-rate dip smaller than run-to-run spread; those came from the Claude API skill's `/claude-api cost-optimize`. Every measurement used earlier models.